`settings` and `add_dirs` are options in the Python Claude Code SDK, later the Claude Agent SDK, that each correspond to a command-line flag. `ClaudeCodeOptions.settings`, for `--settings`, was added in version 0.0.18. `ClaudeCodeOptions.add_dirs`, for `--add-dir`, followed in version 0.0.19. The type that held both was renamed from `ClaudeCodeOptions` to `ClaudeAgentOptions` in version 0.1.0.